**What `prefix_diff.py --scan` looks for**

`prefix_diff.py --scan path/to/repo` searches for code that edits Claude API conversations between requests. On preserved thinking models such as Claude Fable 5.2 and Opus 5.5+, where thinking blocks are bound to the earlier conversation, these edits invalidate reasoning. Its patterns cover:

- timestamps and environment reads inside prompt builders
- slicing of the messages array
- tool lists mutated after session start
- the opening message rebuilt from state
- tool results trimmed after the fact
- reminder tags stripped with a regex
- thinking blocks filtered out
- round trips through the app's own message model
- media caps and URL re-signing